`--omit=optional` (npm), `--no-optional` (pnpm) and `--ignore-optional` (yarn) disable optional dependencies, and so does `optional=false` in `.npmrc`. Any of them stops Claude Code's native binary from downloading, since the `@anthropic-ai/claude-code` package delivers that binary only as an optional dependency. No JavaScript fallback exists. Running the package's `install.cjs` script again won't help either, because it can't place a binary that was never fetched. Remove the flag, confirm that `.npmrc` doesn't set `optional=false`, and reinstall.